**An exception from a Claude SDK helper with no stop reason in it**

A Python developer catches `pydantic.ValidationError`, or a TypeScript developer catches `AnthropicError`, and the message doesn't say why the response ended. This happens with `client.messages.parse()` and with a stream helper given an output format, and it can happen with a tool runner given one, when the structured JSON was cut short. Catching the error is one remedy. The other is using `client.messages.create()` and reading `stop_reason` first. On models later than Claude 5.5, a possible cause is `schema_enforcement_failed`.